The Post-hoc Analyzer in Anthropic's skill-creator plugin is the agent that studies a finished blind comparison between two skills' outputs. Its guidelines ask it to be specific, which means quoting from the skills and execution transcripts rather than just saying "instructions were unclear". They also ask it to be actionable, so each suggestion is a concrete change and not vague advice. The stated goal is to improve the losing skill, not to critique the agent that ran it.